A subagent's thread that has gone idle in a Claude Managed Agents (beta) session still takes up a place, and it stops counting once archived. In Python, the archive call is:

```python
client.beta.sessions.threads.archive(thread_id, session_id=session_id)
```

Advisor consultation threads take no place at all, and neither do threads belonging to a dynamic workflow run. The cap that the remaining subagent threads count against is the maximum of 25 child threads per session.